An engineering manager drafting an internal FAQ wrote that "Anthropic never stores anything we send to the Claude API." A teammate flagged the line, since the company had never asked Anthropic for any special terms.

The teammate was right to push back. The promise the manager had in mind belongs to zero data retention (ZDR), an arrangement under which Anthropic does not store inputs or outputs except where needed to comply with law or combat misuse or harm. ZDR is separate from Anthropic's default approach to data retention. It is available to some Claude Platform and Claude Code for Enterprise customers subject to Anthropic's approval, so an organization without such an arrangement should not describe its usage as zero retention. A Claude Platform user can check whether ZDR applies under Settings > Privacy Controls > Data retention period before rewriting the FAQ.